**We auto-generate server names and our endpoint URLs get long. What ceilings will I hit?** *This is for MCP servers on a Managed Agents agent.*

For the `mcp_servers` array in Claude Managed Agents (beta), which declares an agent's Model Context Protocol (MCP) servers, the limits are these:

- A `name` must be 1–255 characters long and unique within the agent, so make sure your generator can't produce duplicates.
- A `url`, the endpoint of the remote MCP server, can run up to 2,048 characters.
- One agent can declare up to 20 servers.

Every entry must include all three fields, `type`, `name` and `url`. The `type` field has only one accepted value, `"url"`.